Only one Claude Managed Agents arrangement falls outside the product's "not eligible" retention status, and it combines two conditions: the Managed Agents are self-hosted, and they are under Legacy ZDR. Every other use of Managed Agents, including the beta dynamic workflows feature in which an agent writes and starts multi-agent programs, remains ineligible. The status at issue is zero data retention, abbreviated ZDR.